The file `04-protocol-operations.md` is the Step 4 operations subskill of Anthropic's clinical-trial-protocol skill in the anthropics/healthcare repository. Among its instructions, it tells Claude to write five safety reporting subsections, each with a target length: 8.3.5 Adverse Event Reporting (50 lines), 8.3.6 Serious Adverse Event Reporting (80 lines), 8.3.7 Reporting Events to Participants (30 lines), 8.3.8 Events of Special Interest (30 lines) and 8.3.9 Reporting of Pregnancy (40 lines). What the skill produces is a preliminary protocol only. It is not FDA or institutional review board (IRB) approval, and it is not medical, legal or regulatory advice.